**Q: Self-hosted runner, slow checkout hook, session setup fails at the half-hour mark. Why?**

You're hitting a default time limit. Claude Code 2.1.307 (October 21, 2026) changed the self-hosted runner so that checkout hooks are stopped after 30 minutes by default, and a stopped hook fails the session's setup. The option that controls this is `--checkout-hook-timeout-min`. When a hook needs more than 30 minutes, you have two choices: raise the value or set it to `0`. For example:

```
--checkout-hook-timeout-min 60
```

```
--checkout-hook-timeout-min 0
```

If long-running checkout hooks began failing once your runner moved to 2.1.307, check this option first.